A Claude API request may specify `code_execution_20260521` or `code_execution_20260120`, be accepted, and yet offer only the Bash and file operations of `code_execution_20250825`. The model on which the code execution tool acts this way is Claude Haiku 4.5. That model takes the newer tool types but has no programmatic tool calling (calling the request's other tools from sandbox code). REPL state persistence relies on programmatic tool calling, so it is missing there too.